Before any work can be delegated inside a session of the Claude Managed Agents beta, the agent that will do the delegating needs to be configured for it. Consider a team that wants contract files reviewed in parallel by several subagents. They first update the lead agent so that it has its delegation setup, and then they start a session that points at that lead agent. The order is agent first, session second, because the setup lives in `multiagent`, a top-level field on the lead agent, known as the coordinator.